**Q: What are my options for steering what Claude Code actually does, and which ones are guaranteed? I figured skills were purely up to the model.**

Skills appear on both sides. Claude Code's controls over what gets done split into two groups.

The non-deterministic options, where Claude decides, are your prompt, `CLAUDE.md` and the skills Claude picks up itself. Claude reads these and usually follows them, with no guarantee.

The deterministic options, which you configure and Claude Code applies instead of leaving them to the model, are hooks and the choice of which skills only you can start. So a skill that Claude picks up on its own is a matter of Claude's judgment, while restricting a skill so that only you can start it is configuration.